"No Inter" was the first rule that a literary magazine's developer added after reviewing issue pages drafted by Claude Opus 4.5. The rule worked narrowly: several of the next drafts arrived in Space Grotesk instead.

Anthropic's sample `<frontend_aesthetics>` system prompt, a snippet for steering Claude away from generic web design, anticipates both steps. It states a positive goal of beautiful, unique, interesting fonts, and it lists the overused families to avoid: Inter, Roboto, Arial and system fonts. It also warns Claude that it still converges on common choices across generations, and Space Grotesk is the example it gives. These are the font-related lines, taken from three places in the snippet:

```text
- Typography: Choose fonts that are beautiful, unique, and interesting. Avoid generic
fonts like Arial and Inter; opt instead for distinctive choices that elevate the
frontend's aesthetics.
```

```text
- Overused font families (Inter, Roboto, Arial, system fonts)
```

```text
You
still tend to converge on common choices (Space Grotesk, for example) across
generations. Avoid this: it is critical that you think outside the box!
```

The magazine's system prompt needs all three, since banning one font covered only part of the problem.